An internal communications manager is drafting a plan to get staff using a new AI tool and wants an example where uptake spread without a top-down list of approved tasks. Anthropic's case study of World Wide Technology (WWT) describes one. WWT gave its employees Claude, encouraged them to experiment, and watched them solve problems that had never made anyone's priority list. Employees found hundreds of uses, from preparing quotes to researching customers. Usage grew from a couple hundred Claude users in the first month to about 9,000 employees a month, more than any other AI tool at WWT, which makes Claude the company's most-used AI tool according to the case study.